Life scientists who have only a few minutes at a time, and who want to practice directly in Claude, are matched by the format of one Claude Academy course. No lesson runs shorter than 2 minutes or longer than 7, and the majority consist of hands-on exercises in Claude. The course with this format is the 40-lesson AI Fluency for Scientists (beta).